Confidence intervals at levels such as 90% or 95% express the uncertainty in a valuation when it is simulated across many scenarios. They are reported together with the probability distribution of valuations, risk metrics (VaR, meaning value at risk, and probability of loss) and summary statistics (mean, median, standard deviation). That set of results is the Monte Carlo output specified by `creating-financial-models`, a custom Claude skill in Anthropic's claude-cookbooks repository.